# How to call a Bedrock global endpoint from the terminal

These steps send a message to Claude through Amazon Bedrock's `bedrock-runtime` endpoint from a shell, with either cURL or the `ant` CLI.

**1. Pick the model ID.** Bedrock has two endpoint types, and the ID's prefix chooses between them. A `global` prefix requests dynamic routing, while geographic prefixes such as `jp` (Japan) or `au` (Australia) guarantee routing through particular regions. Confirm that your model offers the type you want, since this differs by model. Both commands below use `global.anthropic.claude-opus-5-6`. Global is the recommended type where data residency is flexible: requests go to regions with available capacity, availability is highest, and no premium applies.

**2. With cURL, place the model ID in the URL.** Set the three AWS credential variables first, then run:

```bash
curl https://bedrock-runtime.us-west-2.amazonaws.com/model/global.anthropic.claude-opus-5-6/invoke \
  --aws-sigv4 "aws:amz:us-west-2:bedrock" \
  -u "$AWS_ACCESS_KEY_ID:$AWS_SECRET_ACCESS_KEY" \
  -H "x-amz-security-token: $AWS_SESSION_TOKEN" \
  -H "content-type: application/json" \
  -d '{
    "anthropic_version": "bedrock-2023-05-31",
    "max_tokens": 1024,
    "messages": [{"role": "user", "content": "Hello, world"}]
  }'
```

The JSON body has three fields here: `anthropic_version`, `max_tokens` and `messages`. The model is named only in the path, just before `/invoke`.

**3. With the `ant` CLI, pass the model as a flag.** The region comes from the `ANTHROPIC_BEDROCK_REGION` environment variable:

```bash
ANTHROPIC_BEDROCK_REGION=us-west-2 ant messages create \
  --model global.anthropic.claude-opus-5-6 \
  --max-tokens 1024 \
  --message '{role: user, content: "Hello, world"}'
```